# Reading status codes and errors in Zoom RTMS

Zoom RTMS, which streams media to apps over a signaling connection and a media connection, reports outcomes with numeric status codes. The RTMS troubleshooting guide in the partner-built Zoom plugin (Anthropic's knowledge-work-plugins repository) lists six of them as a partial reference.

| Code | Name | Meaning |
|---|---|---|
| 0 | `STATUS_OK` | Success |
| 3 | `STATUS_INVALID_SIGNATURE` | Invalid signature |
| 8 | `STATUS_DUPLICATE_SIGNAL_REQUEST` | Already connected (signaling) |
| 16 | `STATUS_DUPLICATE_MEDIA_DATA_CONNECTION` | Already connected (media) |
| 40 | `STATUS_INVALID_RTMS_SESSION_ID` | Invalid RTMS session ID |
| 43 | `STATUS_INVALID_MEDIA_TRANSCRIPT_SROUCE_LANGUAGE` | Invalid transcript source language |

The name for code 43 is listed with the spelling "SROUCE".

Signature failures have a specific cause in Video SDK sessions. Those apps must sign with the SDK Key in the role of `clientId` and the SDK Secret in the role of `clientSecret`, and their webhook payloads carry `session_id` where a meeting has `meeting_uuid`. Signing with OAuth credentials or with `meeting_uuid` fails validation. The expected computation is `HMAC-SHA256(sdkSecret, "sdkKey,sessionId,streamId")`.

The guide treats the SDK's "Invalid status" message separately from this table. It appears on join while the SDK is still cleaning up from the previous session, and the suggested handling is a delayed retry:

```javascript
try {
  client.join(payload);
} catch (error) {
  if (error.message?.includes('Invalid status')) {
    console.warn('SDK cleaning up, retrying in 2s');
    
    setTimeout(() => {
      client.join(payload);
    }, 2000);
  }
}
```